When a conversation on Claude Opus 5.6, Opus 5.5, or Opus 5 is blocked and another model supplies the answer, that answer is its own charge, priced at the answering model's rates. If Opus 5.5 falls back to Opus 5, for example, Opus 5 rates apply to it. Because the re-run misses the cache, Anthropic issues a compensating credit. This is how fallback requests are billed for users who have automatic model switching on.